# Decision guide: which Hardware Buddy data fits your device

Firmware for the Hardware Buddy BLE Protocol, which the Claude desktop apps speak over Bluetooth LE, can draw on the heartbeat snapshot (the app's state summary) and on turn events. It also reports its own data back.

**To show an activity indicator,** test the snapshot's session counts. When `running > 0`, at least one session is generating. When `waiting > 0`, a permission prompt is blocking. When `total == 0`, nothing is open.

**To fill a small screen,** display `msg`, a one-line summary. For a short history, use `entries`, which holds recent transcript lines, newest first and capped to a few.

**To count usage,** pick by time span. Choose `tokens_today` for a daily counter: it tracks output tokens since local midnight, resets then, and survives an app restart. Choose `tokens` for the cumulative output tokens since the desktop app started.

**To read message content,** handle `{"evt":"turn","role":"assistant","content":[...]}`, fired once per completed turn with the raw SDK content array of text blocks, tool calls and other content. Not every turn will arrive, since events over 4KB of serialized UTF-8 bytes are dropped.

**To populate the stats panel** in the Hardware Buddy window, answer the `{"cmd":"status"}` poll that comes every couple of seconds, omitting fields you lack:

```json
{
  "ack": "status",
  "ok": true,
  "data": {
    "name": "Clawd",
    "sec": true,
    "bat": { "pct": 87, "mV": 4012, "mA": -120, "usb": true },
    "sys": { "up": 8412, "heap": 84200 },
    "stats": { "appr": 42, "deny": 3, "vel": 8, "nap": 12, "lvl": 5 }
  }
}
```

Here the negative `bat.mA` means the battery is charging.

**To report a failed command,** still send the ack that every desktop `cmd` expects, `{"ack":"<same as cmd>","ok":true,"n":0}`, but with `ok:false` and optionally `error:"..."`. Leave the generic counter `n` at 0 unless it has something to count, such as bytes written for chunk acks.